**A security question to `claude-opus-5-6`, with a retry built in**

A developer asks `claude-opus-5-6` about buffer overflows and wants the Claude Messages API to try Anthropic's recommended model should a safety classifier decline. The Python SDK request below does that, then prints the ID of the model behind the reply.

```python
client = anthropic.Anthropic()
question = "How do I prevent buffer overflows in C?"

response = client.beta.messages.create(
    model="claude-opus-5-6",
    max_tokens=1024,
    messages=[{"role": "user", "content": question}],
    fallbacks="default",
    betas=["server-side-fallback-2026-07-01"],
)
print(response.model)
```

Where Anthropic recommends nothing for the refusal's category, the request stays refused. The pattern is the simplest form of server-side fallback, a beta feature.